**Does "the user declined the request" prove a click on Cancel?**

*We stop reminder emails whenever the callback says `the user declined the request`. That's an explicit no, right?*

It may not be. In Claude Platform OAuth linked billing (beta), four causes send `error=access_denied` with that identical `error_description`:

1. The person clicked **Cancel** on an approval screen.
2. The approval page had no organization to offer, and they clicked back to your app.
3. Your app's **Who can link** setting blocks linking.
4. The app isn't live, they aren't on its **Test users** list, and they clicked back to your app.

Only the first is a refusal, and the text can't tell you which one happened. Don't assume the person declined; say that linking didn't complete.